**Q: If step two depends on what step one found, can a Claude Managed Agents workflow decide that on the fly? I assumed all the steps were fixed up front.**

The steps can depend on results. A workflow is a program that the agent writes, and inside a phase (a named stage of the run) it can both repeat work and choose its next step based on what an agent returned. A common case is a revision loop: the program has a draft revised until a review passes or a set number of rounds is used up. The program makes these choices by itself, since agents' results go to the program and not to the session's agent. This is part of dynamic workflows, a beta feature of Claude Managed Agents.